Samir, an event planner, starts a task to sort vendor quotes and chooses the mode that skips approvals, but the app bounces him back to approving things by hand. The notice reads `Auto isn’t available for this task. Switched to Manual.` His company runs Claude Desktop on third-party (3P) with an LLM gateway.

That message, like `Couldn’t switch to Auto.`, means that Claude Code can't run Auto mode for the task. One possible reason is that the task's model doesn't support Auto mode. Samir should pick a model that does support it, and then pick **Auto**. A coworker's screen may word things differently, because some installs still show `Automatically approve` and `Manually approve` in these messages. For a scheduled task, which keeps its stored mode, each run on an unsupported model switches to **Manual** again.